An outreach lead at a water agency needs a poster and a short presentation for a town meeting. She has been asking Claude Desktop for wording, then rebuilding the layouts herself in other tools.

Claude for Government has two beta settings for this, under **Product availability** on the admin portal's **Config** page. **Artifact types > Design** lets members ask Claude for a design, such as a mockup, poster, or web page, and edit it with Claude. **Artifact types > Slides** does the same for a slide deck. Both are off by default and apply to Claude Desktop 6.6395.0 or later, so a tenant administrator or organization owner needs to turn on each one she requires.

If an administrator later turns one off, members cannot start new designs or new decks of that type. The designs and decks they already have are not deleted.